**I assumed Ryu Yokoji's Code with Claude talk for freee kept AI away from core work like payroll and treated it as a helper on the side. Correct?**

No. The session by Ryu Yokoji, freee's Co-Founder and CAIO, covered the guardrails that let AI fully run core operations, and accounting and payroll are the two examples named. In freee's account, the guardrails are what allow AI to handle that work in full. Yokoji also addressed a change on the customer side, namely the shift of freee's customers becoming builders. Both topics appeared alongside his walkthrough of the design philosophy behind freee-mcp, which freee released as official open-source software.